**Troubleshooting Claude refusals: which reference answers which symptom**

A refusal is a Claude API response that declines the request. These entries match common points of confusion to the Claude Platform reference or example that addresses them.

**"My handler was written for single requests, and now we use batches."** Read "Refusal responses". Besides the fields and timing of a refusal, it documents how one appears in batches, and it does the same for threads, compaction and Managed Agents.

**"A refusal came back with a category value that I don't recognize."** The refusal category classifies the refusal, and more than one value exists. Look the value up in "Refusal categories" to learn its scope, the models that can produce it, and the handling it calls for.

**"I want my own code to recover from a refusal."** The example "Retrying a refused request on another model" walks through it. Your code identifies the refusal and passes the request to a second model, and the conversation stays there afterward.

**"My retry on Google Cloud returns a 400 error."** On Claude Models on Google Cloud (Google managed), check whether you send the `fast-mode-2026-02-01` beta. A standard-speed request with that beta fails with a 400, and fast mode doesn't need it on that platform, so remove it.

**"I can't tell which speed the answer ran at."** Read `usage.speed`. In a stream it holds the value from the first event, and no field reports the speed of a fallback model that takes over later.